Signing in with Claude arrived in beta on December 16, 2026. It let users sign up or sign in with their Claude account from a developer's connector, app, or website. The developer's path had three steps:

1. Create the sign-in app in the Claude Console, with no access request.
2. Test it with up to 10 test users.
3. Publish it for review.